# Test plan: fixtures for a Claude Enterprise sync tool on API version `2026-10-21`

**Context.** A Python tool copies RBAC (role-based access control) data and Claude Enterprise Analytics figures into an internal dashboard. It calls `client.beta.organization.rbac_groups`, `.rbac_roles` and `.analytics` with a scoped key that the primary owner created in claude.ai.

**Risk.** Newer SDK releases send API version `2026-10-21` by default. On that version several responses omit fields the tool used to read, and the API raises no error about it. Tests that check only for a successful call would pass while the dashboard goes blank.

**Approach.** Rebuild the fixtures in the new shape and assert that the required field is present.

```python
REQUIRED = {
    "rbac_group": "role_ids",
    "rbac_group_member": "rbac_group_id",
    "rbac_role": "display_name",
    "activity_summary_response": "data",
}

def check(kind, payload):
    assert REQUIRED[kind] in payload

def check_per_user_row(row):
    assert "email_address" in row["actor"]
```

**Cases to cover.**

1. Groups: create, list, retrieve and update all return `role_ids`. Remove `roles` from the fixtures.
2. Group members: list, add and remove identify the group by `rbac_group_id`. `group_id` is gone.
3. Roles: list and retrieve give the label as `display_name`, with no `name`.
4. Activity summaries: results arrive under `data`, previously `summaries`.
5. Per-user usage reports and per-user cost reports: the address is `actor.email_address`, previously `actor.email`.

**Exit criterion.** No fixture contains an old field name, and each parser raises an exception when its new field is missing instead of falling back to an empty default.